HIPAA eligibility does not extend to `/v1/messages` requests on Claude Platform that use `skills`, and it does not extend to `/v1/skills` either. These are the applicable endpoints of Agent Skills, the reusable resources that supply Claude with domain-specific workflows and best practices. The same feature is also ineligible for zero data retention, so it carries a "Not eligible" status in both data handling categories.